**My chat UI has a stop button that quits reading Claude's streamed answer early. I use the SDK thread helper. Do I need to clean anything up before the user's next message?**

Yes: close the stream. When you stream a turn through the SDK helper for message threads, the beta Messages API feature that keeps a conversation on the server for a short time, you must either read the stream to its end or close it. Doing one of those frees the thread for the next turn.

For a stop button, have the handler close the stream instead of just abandoning the read loop. For turns that run normally, reading until the end is enough. The rule is the same for the helper in Python, TypeScript, C#, Go, Java, PHP and Ruby.